**`CACHE_FILE` in a Bash status line script for Claude Code**

`CACHE_FILE` is the variable that holds the per-session cache path in a Bash script for Claude Code's status line, the bar that displays a configured script's output. Three steps set it. `cat` captures the JSON session data from stdin, `jq -r` extracts `.session_id`, and the ID is appended to a path under `/tmp`. Because the session ID is stable within a session and unique per session, each session gets its own file.

```bash
input=$(cat)
SESSION_ID=$(echo "$input" | jq -r '.session_id')
CACHE_FILE="/tmp/statusline-git-cache-$SESSION_ID"
```